Viewing someone else's shared screen in the Zoom Video SDK for Windows relies on an object that the SDK hands to the app during an event, an `IZoomVideoSDKShareAction`. The Zoom plugin's Windows guide subscribes with it in one line:

```cpp
shareAction->subscribeWithView(shareHwnd, ZoomVideoSDKVideoAspect_Original);
```

The `shareAction` pointer is a parameter of the screen share callback on `IZoomVideoSDKDelegate`, so the line goes inside that callback, `onUserShareStatusChanged`.